With an empty key vault created for a museum's audio-guide agents, the engineer's next task is letting their self-hosted Claude Managed Agents server write to it. The vault belongs to this deployment alone and uses Azure role-based access control, as it should, since an Azure role covers a whole key vault.

The server authenticates to Azure Key Vault with Microsoft Entra ID, as it does for Microsoft Foundry. Access comes from a custom role:

1. Replace `SUBSCRIPTION_ID` in the release archive's `iam/azure-key-vault-role.json`.
2. Create a custom role from that file.
3. Assign the role on the key vault to the identity that the server runs as.

The settings file names the vault:

```yaml
secret_store:
  type: azure_key_vault
  vault_url: https://my-vault.vault.azure.net
  prefix: cma-server-prod--
```

Before relying on the key vault, run `cma-server validate-store` against it. That command creates, reads, and deletes a test secret.